The Claude Android widget can be resized once it has been placed on the home screen. To do so, drag the edges of the widget. Resizing is optional and is the last step of setup, coming after the widget has been dragged to a location and released. The widget is available on Android 8.0 Oreo and above.